# Questions and Answers for MCP Extension Authors and SDK Maintainers

**When did extensions become official in the Model Context Protocol (MCP)?**
Protocol version `2026-07-28` made extensions, optional capabilities beyond the core protocol, an official part of MCP. The practice is older than that: on `2025-11-25` and earlier, many SDKs, clients and servers already negotiated extensions as part of the `initialize` handshake.

**Must an SDK handle the `extensions` field on `2025-11-25` and earlier to conform?**
No. The field is absent from the published schemas for those versions, and conformance does not depend on it. An SDK that can pass `capabilities.extensions` through `initialize` is nevertheless encouraged to, so that an extension works consistently from one protocol version to another.

**Who defines the settings that accompany an extension identifier?**
The extension does. Every extension specifies the schema for its own settings object, the value stored under its identifier in `extensions`. An entry such as `"io.modelcontextprotocol/ui": {}` indicates that there are no settings.

**Should an extension say what happens when a peer does not support it?**
Yes, describing the expected fallback behavior is good practice. A server that offers UI-enhanced tools should still give meaningful text content to a client that lacks the UI extension. A server that requires a particular authentication extension can instead reject connections from clients without it.

**Where does the specification go after the extension joins the core?**
If a Standards Track SEP promotes the extension into the core specification in protocol revision R, its specification is moved to the `specification/archived/` directory once R is released.